**Some requests in my app need a quick reply and others need deep reasoning. Which knobs do I have on Claude Models on Google Cloud (Anthropic managed), and do they work on whichever model I pick?**

You have fast mode, effort and thinking. Thinking is available as adaptive thinking, extended thinking, interleaved thinking and preserved thinking, and turning off thinking is supported too. None of these has a beta label. Four related features are in beta: task budgets, per-message effort, progress updates and thinking titles.

Don't assume every model has every knob. Being available on this Google Cloud offering and being supported by a particular model are separate matters. Each feature's documentation page states its model support under **Availability**, so check there for the model you plan to call.